**Do we have to choose between Claude watching alerts and Claude joining incident rooms? Also, will someone need to @-mention it every time?**

You can use either mode or both. Setup for Claude Tag on-call (Team and Enterprise plans, at `claude.ai/oncall`) offers two ways for Claude to work in Slack:

* **Watch your alerts.** Claude watches your monitoring tools and posts its findings in a channel you choose.
* **Join incident channels.** Claude joins the incident channels you pick and investigates alongside your team.

In the second mode, Claude doesn't wait to be tagged, so nobody has to mention it to get it started. You can also set a channel-name prefix, like `incident-`, to have Claude join public channels whose names match.